# Trade-off analysis: block or allow when Inference hooks get no verdict

Failure handling is the Inference hooks setting that tells Anthropic what to do when a Claude Enterprise organization's AI security server, the HTTPS service that allows or denies governed requests, gives no usable answer. It applies in three cases: the server cannot be reached, it returns an error, or it exceeds the verdict timeout. The organization chooses that timeout, and the default is 5 seconds.

| | Block | Allow |
|---|---|---|
| One failed check | The request is stopped | The request proceeds without inspection |
| Circuit breaker tripped | Every request is stopped | Every request proceeds without inspection |

The second row deserves the most thought. Sustained failures attributable to the server trip a circuit breaker. Anthropic then stops contacting the server, and the failure handling choice governs all requests. An automatic reset is possible when the server returns verdicts again.

Reach matters too. The hook runs on Anthropic's servers, between the client sending a request and the model running, with nothing installed or deployed on user devices. It covers governed requests uniformly across all of the organization's Claude products, so the choice is felt in all of them.

Failure handling is separate from the controls for a gradual start, which address how much is enforced:

- **Shadow mode** observes verdicts on live traffic and does not act on them.
- **A rollout percentage** limits inspection to a chosen fraction of requests.
- **Exclusions** exempt members, but only those set to **Custom roles** who are also assigned a chosen role.